**Q: Why does the Claude extension for Chrome want "debugger" access? I'm not a developer and I'm not debugging anything.**

Despite its name, `debugger` is the permission that allows Claude in Chrome to control your browser. Clicking buttons, typing text, and taking screenshots when you ask Claude to complete a task all depend on it.

Three related permissions cover seeing pages and acting on them. `scripting` lets Claude read text on webpages, and `system.display` tells it the size of your screen so that it clicks in the right places when automating tasks. With `webNavigation`, Claude can intervene if it detects that you are on a high-risk website. You need to grant all four to install and use the extension.